**Pointing a Bedrock agent's skills entry at a folder path in Terraform**

To name a folder by its absolute path in the skills of a Managed Agents agent on Amazon Bedrock, check four limits first. The length stops at 1024 characters, all of them printable ASCII. A ".." segment is not allowed, and neither is a template variable. Sessions write to `/mnt/memory`, so that folder and everything below it are excluded. A value such as `/workspace/skills` meets all four. In the public beta Anthropic Terraform provider, `anthropics/anthropic`, the value goes in the optional `path` string of `skills.sandbox_path` on the `anthropic_beta_bedrock_agent` resource.

```terraform
skills = [
  { sandbox_path = { path = "/workspace/skills" } }
]
```